Subtext is a plugin listed in the Claude marketplace, at claude.com/marketplace/plugins/subtext. Its listing describes two functions: reviewing Subtext session recordings and managing privacy rules. The description reads in full, "Review Subtext session recordings and manage privacy rules". The plugin carries the "Anthropic verified" label, and its marketplace page includes a "View source" link under the heading "Plugin source".